**The per-card drill flow of `/law-student:flashcards`**

The flashcards skill in Anthropic's law-student plugin, part of the claude-for-legal repository, runs each card through five steps during a drill. Claude shows the question and waits. The student answers, or types "skip" or "don't know". Claude then shows the answer, and the student self-assesses as `right`, `partial`, `wrong` or `don't know`. Last, the card's bucket (its place on the scale from new to mastered) and its next review date are updated to match that rating.